Async tools in Claude Managed Agents (beta) define when a waiting agent acts again. The agent calls tools through short scripts that it writes, and it waits until a script gives output, a script ends, or a message arrives. At that point it has three options: respond, start more scripts, or wait again.